In a Slack channel with a guest, Claude may still answer a workspace member who never mentioned it. A guest's message without a mention is different: outside the threads Claude is part of, Claude takes it as context rather than a request. This applies under Claude Tag's **Channel only** guest value (**New** version), where the default of replying unprompted is unchanged by a guest's presence. To confine Claude's replies to @-mentions and to threads it has already joined, turn off **Respond automatically** for that channel; the setting starts out on.